**Fields a Zoom chatbot message must get right**

Zoom chatbot messages require `account_id`, which is sent together with `robot_jid` and `to_jid`:

```javascript
// Required for chatbot messages
{
  "account_id": process.env.ZOOM_ACCOUNT_ID,  // Don't forget!
  "robot_jid": process.env.ZOOM_BOT_JID,
  "to_jid": toJid
}
```

The recipient in `to_jid` should come from the incoming webhook's `toJid`, as in `await sendMessage(payload.toJid, accountId, content);`. Leaving out `account_id`, addressing the wrong `to_jid`, and formatting the content incorrectly are the three common causes that the Zoom plugin's Team Chat troubleshooting guide, in Anthropic's knowledge-work-plugins repository, lists for "Messages not appearing in Team Chat".